**Briefing: older and newer Datadog endpoints**

The file `references/api.md` belongs to the datadog-api skill of the datadog plugin in Anthropic's claude-tag-plugins GitHub repository. It is a Datadog REST API endpoint reference spanning validation and org, metrics, logs, monitors, downtime, dashboards, SLOs, events, APM/traces, incidents, notebooks, hosts and tags, users and teams, and RUM. In three places among metrics and monitors, an older call sits beside a newer one, and the older call's status differs each time.

**Deprecated: metric search.** `GET /api/v1/search`, used with `q=metrics:<prefix>`, is marked deprecated. Its replacement is `GET /api/v2/metrics`, which lists tag-configured or queryable metrics.

**Legacy: muting a monitor.** `POST /api/v1/monitor/{id}/mute`, with a body like `{"scope":"host:foo","end":<unix_s>}`, and its `unmute` counterpart, with `{"scope":"...","all_scopes":false}`, have been removed from the API reference, though both still respond. The skill prefers a v2 downtime, which suppresses monitor notifications, set with `monitor_identifier.monitor_id`. Cancelling the downtime is the preferred way to unmute.

**Both listed: time-series queries.** `GET /api/v1/query` carries no deprecation label. It takes `query` plus `from` and `to` in unix seconds. `POST /api/v2/query/timeseries` is the newer interface, and moving to it changes three things:

- Timestamps are in milliseconds, inside a body of type `timeseries_request`.
- One call can hold multiple queries and formulas.
- Every query needs a `name` for the `formulas[]` array to reference, and `{"formula":"<name>"}` passes a query through.